**`beta:worker` is unavailable with Google Cloud credentials**

`ant beta:worker` is an `ant` CLI command that Claude Models on Google Cloud (Anthropic managed) doesn't support. The limit applies even when the CLI is the latest release (1.43.0 or later), the project and workspace ID are set, and `ant auth status` reports `Google Cloud` as the active credential. Managed Agents itself works on this platform, and self-hosted workers for it are written by the developer.